**Performance and resource changes in Claude Code 2.1.208**

Claude Code 2.1.208 reduced CPU, memory and disk use, according to its changelog. Caching tool-pool assembly cut per-tool-call CPU overhead in print/SDK sessions with many MCP (Model Context Protocol) tools, for up to 7x faster tool rounds at high tool counts. The file edit read cache was bounded to 16 MB instead of pinning up to 1,000 full files. Pruning superseded file-history backups reduced session transcript size by up to 79x in edit-heavy sessions and bounded checkpoint disk usage.